**One rebuild or two when the forward proxy rotates its CA?**

*I maintain custom Claude Enterprise MCP tunnel stack images that have our forward proxy's CA added. The network team replaces that CA next month, and I'd like a single rebuild on cutover day.*

Plan for two builds, one on each side of the change.

- **Before the CA changes:** put the old certificate and the new certificate together in `forward-proxy-ca.crt`. Build the images, pin the digests, and apply the change.
- **After the CA changes:** leave only the new certificate in the file, then build, pin, and apply again.

That overlap is the only time when `forward-proxy-ca.crt` holds two CAs. Each build repeats just the five steps for adding the forward proxy's CA to the images.